Update Work Item, `POST /v1/environments/{environment_id}/work/{work_id}`, is a beta endpoint of the Claude API for patching work item metadata. It lists three headers, all optional: `anthropic-version` (a string), `anthropic-beta` (an array of `AnthropicBeta` values) and `anthropic-workspace-id` (a string). Its example requests send the first two together, with these values:

```
anthropic-version: 2026-10-21
anthropic-beta: managed-agents-2026-04-01
```